Marketing teams that want to know how their brand shows up in AI search, and to publish content that earns more visibility, are the customers of a North American software startup whose clients include Ramp, Kayak, Chime, Carta and Rippling. On its platform, one job is writing long-form content and the other is checking that content before release, and Claude handles both. The startup is AirOps, the subject of an Anthropic customer case study.